The `model` field of an agent in Claude Managed Agents (beta) is required and selects the Claude model that powers the agent. It accepts two forms. The first is a model ID string, such as `"claude-opus-5-6"`. The second is an object that holds the ID alongside further settings:

```json
{"id": "claude-opus-5-6", "speed": "standard", "effort": "high", "inference_geo": "global"}
```